**`telemetry_destinations().test` in the Anthropic Rust SDK**

`client.organization().telemetry_destinations().test(TelemetryDestinationTestParams)` is the Anthropic Rust SDK method for testing one of an organization's telemetry destinations. It sends `POST /v1/organizations/telemetry_destinations/{destination_id}/test`, with `{destination_id}` picking the destination under test. The awaited result is a `TelemetryDestinationTestResponse`, a different type from the `TelemetryDestination` that `retrieve` on this resource returns.

```rust
// params: TelemetryDestinationTestParams
client.organization().telemetry_destinations().test(params).await
```